The strategy lead at a shipping company has a question that touches both corporate finances and energy. He doesn't write database queries, he isn't sure where each figure is kept, and he wants to see where every result came from before he shows it to his board.

S&P Global - Adaptive Retrieval, listed as a plugin in the Claude marketplace, takes a natural language query, meaning a question written in ordinary words. According to its listing, the system then does three things. It dynamically routes across S&P Global data sources, from Market Intelligence to Energy data. It generates the queries. It assembles cited results automatically.

For the strategy lead, the manual step is writing the question. Choosing among the S&P Global data sources and composing the queries fall to the system, and the results it assembles carry citations.